For patent retrieval and analysis inside a workflow driven by a large language model (LLM), the Claude marketplace on claude.com lists a plugin called Clerq MCP. According to that listing, the plugin is AI-powered, and what it offers LLM-driven workflows is semantic retrieval of patents together with the ability to analyze them.